A solutions consultant, Aiko, is helping a client decide whether connecting their partner data to Claude is worthwhile. The client asks what kinds of background information Claude could retrieve about accounts, partners and deals, and Aiko wants to answer with specifics.

She can point to the Crossbeam plugin in the Claude marketplace. Half of its 16 tools, eight in all, start with "get":

```
get_account_context
get_ecosystem_activity
get_list_context
get_partner_context
get_partner_opportunity_context
get_partner_overlaps_shared_context
get_partner_suggestions
get_partner_wishlist
```

Five of those names end in `_context`, covering accounts, lists, partners, partner opportunities and shared partner overlaps. The other three refer to ecosystem activity, partner suggestions and a partner wishlist. The plugin provides them through the Crossbeam MCP Server, which connects a Claude workspace to Crossbeam.